**Q: I've built up a lot of work in Claude, and now the Artifacts row is gone from my sidebar. Did the update wipe my old stuff, and where am I supposed to look?**

Nothing was wiped. When the Artifacts row became Your library, a change the Claude changelog announced on December 14, 2026, existing chats and artifacts were all kept. To get started, open Your library in the sidebar, where the row sits between Projects and Scheduled. It keeps chats and artifacts together, so both older conversations and artifacts can be reached from there. The new row appears on Free, Pro, Max, and Ultra plans on the web and Claude Desktop. Team and Enterprise plans and the mobile apps keep the Artifacts row.